A game studio wants a chart of what each claude.ai project cost on each day of November. Its developer's first draft loops over the calendar and sends thirty requests.

One report covers it. In the Usage and Cost Analytics API, setting `time_bucket_width` to `1d` on a report grouped by project or project tag produces separate rows for every day. With the Python SDK:

```python
client = anthropic.Anthropic()

rows = client.beta.organization.analytics.cost.list(
    starting_at="2026-11-01T00:00:00Z",
    ending_at="2026-12-01T00:00:00Z",
    group_by=["claude_project_id"],
    time_bucket_width="1d",
    limit=1000,
)
```

The parameter is called `timeBucketWidth` in the Java and PHP SDKs and `TimeBucketWidth` in the C# and Go SDKs. A daily request of this kind can span up to 31 days. Grouping by project or by project tag (a label the organization puts on a project) is a beta feature, limited to Claude Enterprise organizations with access to project tags.